Quality, cost-effectiveness and scalability together decided which model Scribd, Inc. would use to generate metadata for user uploads. The company had first looked at other options, open source alternatives among them. Scribd data scientist John Strenio said the winning model was competitive in the team's experiments, and that performing a large volume of inference in a very short time was a big factor. That model was Claude, which he called "the right mix of everything." Anthropic's case study, where he is quoted, gives no model version.